The inventory-planner skill, part of Anthropic's small-business plugin in the GitHub repository anthropics/knowledge-work-plugins, sizes every reorder on the 28-day sales rate and never on a hotter 7-day rate. It calls that rate `sizing_velocity`, meaning units sold in the last 28 days divided by 28. Two formulas produce the quantity:

```
target    = (60 + lead_time_days) × sizing_velocity
order_qty = target − stock_on_hand − units_on_order
```

The first line sets how many units the business should hold, and the second removes what is already on the shelf or on its way.